One all-company email on the morning of launch was the whole plan, until the internal communications manager at a media group remembered how quickly the last software announcement was forgotten. She wants a calendar for introducing Claude Enterprise.

The Claude Enterprise administrator guide recommends a multi-channel communication strategy in four stages. Two weeks before launch, she sends communications that highlight benefits and use cases. On launch day, staff get an executive announcement, a getting started guide and the training schedule. During week 1 after launch, she shares tips and tricks along with success stories from pilot users. After that, communication is ongoing: weekly tips, monthly newsletters and quarterly business reviews.

Following this plan means lining up an executive for launch day and collecting stories from the pilot group in time for the first week.